Monitoring for a pharmacy-technician flashcard app on Amazon Bedrock tracks latency and errors. Its developer wants a new chart, one line per model, for card requests that succeed but contain no card.

Those requests may be classifier refusals, which error rates don't include. A safety check declines the Messages API request, and the response arrives with status 200 and `stop_reason` set to `refusal`. Amazon Bedrock lists eight models for this:

- Claude Fable 5.1 and Claude Fable 5
- Claude Mythos 5.1 and Claude Mythos 5
- Claude Opus 5.5 and Claude Opus 5
- Claude Sonnet 5.5
- Claude Haiku 5.5

No 5.2 or 5.6 model is on that list, and Amazon Bedrock (bedrock-runtime) has a different one. The developer logs each refusal, logs each response served by a fallback model (a second model given the same request), and alerts on the gap between the two counts.